A gift shop owner on a Canva Teams plan has one product photo and a favorite carousel layout with five picture spaces. She assumes that the layout will be chosen and filled for her.

The canva-creator skill in Anthropic's small-business plugin handles it more cautiously. For Canva Pro and Teams users it never auto-selects a template; Claude surfaces the top three matches and confirms one with the owner. It also never skips the slot-by-slot inventory, a table with one row per slot per design, because multi-slot templates render placeholder landscapes when any slot is empty. Finding four unfilled image slots, Claude pauses and asks whether to reuse the photo across all five, wait for four more photos, or switch to a simpler template. Nothing is generated until she picks.